**My key has `write:claude_tag`, yet every change comes back 403 with `claude_tag_writes_not_enabled`. Do I need a different key?**

No, this code describes your organization and not the key. In the Claude Tag API, `claude_tag_writes_not_enabled` means that your organization can only read through this API. A key that lacked the write scope would produce a different `403` code, `api_key_scope_missing`.

The next step is to ask your Anthropic account team what your organization can change. The error's message reads:

```text
changes through the Claude Tag API are not enabled for this organization
```

The Claude Tag API is a beta that is available to Claude Enterprise organizations only.